**Q: If I send the same JSON schema to Claude's structured outputs every day, does the 24-hour cache ever clear? And is my prompt cached with it?**

The 24-hour limit counts from the last time the schema was used, so daily reuse keeps resetting that window. Your prompt isn't part of it: prompts and Claude's outputs are not stored, and the JSON schema is the only thing cached.

Structured outputs (making Claude's response follow a schema you send) have qualified eligibility for zero data retention (ZDR), not unconditional eligibility, and restrictions apply to Covered Models. Strict tool use, meaning `strict: true` on a tool, falls under these same terms because it uses the same grammar pipeline.